**Three shapes of work with Claude on the desktop**

Some tasks are best done turn by turn with Claude. Others are handed off, and others involve building software. Those are the three shapes of work in the Claude desktop app, and a user's job is to recognize which shape the task at hand calls for. To fit different kinds of tasks, the desktop app offers Chat, Cowork, and Code. Of these, Cowork is not on the Free plan; it needs Pro, Max, Ultra, Team, or Enterprise.